**Rejected pushes to very large repositories and the GitHub CLI token**

A push to a very large repository can be rejected if the GitHub CLI token lacks one permission scope, `workflow`. Claude Code began pointing this out on August 27, 2026, with release 2.1.248. When the token was missing the scope, the user saw a warning while running the `/web-setup` command.